Path traversal means leaving a folder through the path itself, and it is a risk for code that handles the Claude API's memory tool. Take `/memories/../../secrets.env`. It begins with `/memories`, but each `..` means "go up one folder," so the path exits the memory folder and reaches a file of secrets. Code that follows such a path lets Claude read, change or delete files that were never notes. Check every path in every memory command before reading, writing or deleting a file. A `rename` command has two paths, and both need the check.